A developer may want to register a Claude Managed Agents session now and give it work later. Such a session sits in `idle`, runs nothing, and gets its tool-execution sandbox only once it first needs one. That state comes from creating the session with no `initial_events`, the optional list of events sent at creation. Supplying the field as an empty list changes nothing, because the API treats it as absent.